**Seeing the raw 403 in the MCP Inspector web client**

Wen is checking that his MCP server rejects under-privileged calls. Whenever he triggers one in the browser, a dialog offers to fetch more permissions, yet he wants to see the refusal itself.

That dialog is the MCP Inspector web client's step-up flow, used when a request needs scopes the current token lacks. It is titled **Additional permissions required**, lists the scopes, and is confirmed with **Authorize**. It differs from re-authorization after an expired or revoked token, which shows a **Re-authentication required** banner.

To get the behavior he wants, Wen uses the server's **Insufficient-scope response** setting to turn step-up off. The `403` then surfaces as an error instead of opening the dialog. Each server has its own copy of this setting, so his other servers keep offering step-up.